**What goes in each `allowed_domains` list**

`allowed_domains` holds the allowlist of sites for one web tool in Claude Managed Agents (beta). Java and PHP write it `allowedDomains`, while C# and Go write `AllowedDomains`. Anthropic recommends setting it on both `web_search` and `web_fetch`, each with its own contents. For `web_fetch`, include only the sites the agent needs. For `web_search`, enter the sites you want results from. Because the setting lives on each tool, configure the two lists individually.